**Q: I heard Anthropic loads its analytics eval results into the warehouse rather than leaving them as CI logs. True?**

True. Anthropic's data team says in its June 3, 2026 article that it stores results like telemetry, not like test logs. Every run lands in a warehouse table with the skill version, git SHA, model ID, per-assertion pass/fail, token count and wall-clock time. The team cites two benefits. First, "Did that change help?" becomes a query. Second, the table builds up a time series, which catches slow regressions in the analytics agent that a single CI run would miss.